The grant-rfp-writer skill in Anthropic's Small Business plugin advises taking the debrief after losing a federal bid. Its opportunity-sources reference gives three reasons: the debrief is usually available on request, most small businesses skip it, and it is the only place the actual scoring becomes visible. In the skill's pipeline record, an opportunity marked Lost carries the debrief if one was taken.